To save an analysis in a dashboard and share it with other people, a Claude user who works with Sigma data can ask Claude to build a Sigma workbook. Workbook building follows the earlier step of exploring and querying that data from the Claude interface. This capability comes from the Sigma connector in the Claude marketplace, whose listing describes the sequence with the words "Ask, build, and share."